**Briefing: reading an ROI report from the Common Room roi-attribution skill**

A report that Claude produces under the roi-attribution skill of the partner-built Common Room plugin connects rep actions to Salesforce opportunities and follows a set order.

It opens with a `Definition: …` line naming the set of rules (stages, types, matching, timing) that the customer agreed. A headline follows. The skill's own sample reads: "4 of 25 accounts the rep sequenced in September opened New Business opps afterwards ($130k open pipeline)."

Next comes a table with one row per opportunity. Its columns are opp, domain, created, stage, amount, label, first touch (rep, action, date) and days from first touch to opp. In path A, the method that matches action rows to accounts by company domain, the first touch is the earliest action that qualifies. A single contact can have several rows, and a row can source an opportunity only with `status: "succeeded"`. A `started` or `failed` row from an earlier date therefore cannot be the reason a deal is called sourced.

The coverage note states what the figures rest on:

- the path used, the slice of activity examined and what that slice excludes
- the number of actions counted, which covers successful ones only
- domain caveats, namely multiple domains per company, subsidiaries, job changers and unmatched rows
- $0 amounts, bulk-created opportunities and test records

Managers who ask "is this play worth it" (a play being a Common Room segment) should not expect a verdict. The skill notes that there is no control group and directs Claude to describe the evidence as thin or strong. Claude also names what would strengthen it, such as a second month of data, a comparable play or contact-level matches.